During an on-call shift, Darnell expected a slash command to run in his Claude Code session, but he had not entered it himself and nothing happened. Claude Code showed `/subtask only runs when you type it yourself in this session`. A colleague had seen a close relative of that message, one containing `didn’t start. To run it, type it yourself`.

Both messages reflect a limitation of Remote Control in Claude Code, and both have the same fix: the person types the command directly. There are two places to do that, the terminal and the Claude mobile app.

If Darnell is at his desk, he enters `/subtask` in the terminal. If he is away from it, he opens the Claude mobile app and types the command there. For the `didn’t start` message, he does the same with whichever command failed to start.